The auto mode classifier in Claude Code, which checks each tool call in place of a permission prompt, consumes a small number of extra tokens per tool call. Effective August 7, 2026, Anthropic stopped charging Claude Code users on Pro, Max, Ultra, and Team plans for this classifier overhead.